Suppose you had Claude build a bundle of skills, commands, and connectors, and now colleagues want it too. There are two ways to hand it over: give it to particular people, or publish it to your organization's library so that everyone in the organization can get it. Both require a Team or Enterprise plan. The place to do this is the page of the plugin itself, for any plugin you produced through **Create with Claude** in claude.ai or the Claude desktop app.